Investigators writing the statistical part of an NIH-funded Phase 2 or 3 protocol under an IND (Investigational New Drug) or IDE (Investigational Device Exemption) application can follow a ready-made outline: sample size determination in 9.2, populations for analyses in 9.3, and statistical analyses in 9.4, with a general approach in 9.4.1 and the primary efficacy endpoint analysis in 9.4.2. These headings belong to Section 9, Statistical Considerations, of FDA-Clinical-Protocol-Template.md, the suggested format that ships with the clinical-trial-protocol skill in the anthropics/healthcare repository on GitHub.